The settings saved without an error, yet the second bucket is still empty. A developer on an online tutoring product built with the Claude API had sent the encrypted records to one bucket and the readable copies to another, and now has nothing to read.

This workspace uses Enterprise Frontier Safeguards (EFS), in beta, which has two storage settings. **Sealed Safety Data storage** takes prompts, responses and model reasoning encrypted in Anthropic's format. **Safety Case and Transcript storage** takes Transcripts (readable copies of a prompt and response) and Safety Cases, which the team reviews.

When a workspace uses both settings, select the same bucket for each. A different bucket might not receive Transcripts and Safety Cases, even if the save succeeds, so a clean save proves nothing about delivery. The setup to plan on is a single bucket for both.